A team may want Claude to call Google APIs as a particular Google Workspace user rather than as the service account stored in its Claude Tag Bundle. A Google Workspace administrator must grant that service account domain-wide delegation. The user's email address then goes into the `gcp_service_account_key` credential. In the Claude Tag API (beta, Claude Enterprise organizations only), the optional field that holds the address is `subject`.